A research lab's administrator has inherited a Claude API environment called `test-final-2`, and nobody in the lab can tell from that label what it is for. She wants something colleagues will recognize at a glance.

Renaming is handled by the Claude API's Update Environment method, in beta, at `POST /v1/environments/{environment_id}`. The optional `name` body parameter sets an updated name for the environment. Its minimum length is 1 and its maximum length is 256, so an empty string is too short.

```bash
curl https://api.anthropic.com/v1/environments/$ENVIRONMENT_ID \
    -H 'Content-Type: application/json' \
    -H 'anthropic-version: 2026-10-21' \
    -H 'anthropic-beta: managed-agents-2026-04-01' \
    -H "Authorization: Bearer $ANTHROPIC_API_KEY" \
    -d '{"name": "python-data-analysis"}'
```

If she needs more room to explain the purpose, the same method accepts a `description` with a maximum length of 1024.